A reporting analyst is about to pull gain figures from TRES Finance and first needs to know whether the costing run is still going, has finished, or never happened at all.

The tres-cost-basis skill in the TRES Finance plugin for Claude Code answers with this GraphQL query:

```graphql
query CostBasisGetStatus {
  costBasisGetStatus {
    status
    firstStartedAt
    lastFinishedAt
    updatedAt
  }
}
```

The query returns four fields: `status`, `firstStartedAt`, `lastFinishedAt` and `updatedAt`. The `status` field takes one of three values. `DONE` means the calculation has finished, `IN_PROGRESS` means it is still running, and `ITEM_NOT_FOUND` means the organization has never calculated cost basis.

The skill tells Claude to report the status clearly. For `IN_PROGRESS`, Claude lets the analyst know it is still running and that he should wait. For `DONE`, Claude reports when it last finished.